**Spend limits on sales-assisted Claude Enterprise plans**

A spend limit on a sales-assisted Claude Enterprise plan stops usage once spending reaches the threshold that was set. An Owner, a Primary Owner, or a custom role with the Billing permission set to "Can manage" can raise the limit to resume usage. If nobody raises it, usage resumes by itself at the start of the next billing period. The organization's account manager handles questions about this.